Before recommending that her agency connect its Wrike workspace to Claude, a systems administrator wants to know how much ground the connection covers. Is it only for making tasks, or does it reach further?

The marketplace listing for the Wrike plugin for Claude answers with a list of 24 tools, the named operations the plugin offers. They cover items, comments, users, the inbox, approvals, workflows, custom item types and custom fields, spaces, attachments, blueprints and request forms. The names begin with verbs: some read or look up data, such as `get_my_inbox` and `search_workflows`, while others create or change it, such as `create_task_item`, `update_items` and `submit_requestform`. She can review all 24 names at claude.com/marketplace/plugins/wrike, where they appear under the heading "Tools".